After months of use, a sales team's agent has piled up notes about customers. Many are duplicates, some are outdated, and the team lead fears the collection will fill up. She wants a cleanup that she can inspect before trusting it.

Dreams in Claude Managed Agents is built for this. A dream is an async job that reads a memory store (text documents that persist across sessions) plus 1–100 past session transcripts. It produces a new, reorganized output memory store that deduplicates, replaces stale entries and surfaces insights. By default the input store is never modified, so she can review the output or discard it. Dreams help keep stores under their cap of 10,000 memories.

The feature is a research preview. Her team needs access to it, and requests need the `dreaming-2026-04-21` header.